Role policies go unread by **Test setup**, the Claude Console's check of customer-owned storage on Amazon S3 (Enterprise Frontier Safeguards, beta). When you build the IAM roles with your own tooling, you therefore compare each role's permissions and trust policy against the CloudFormation template. The permissions should carry your own values in place of the template's references, your region and your KMS key's ARN included. In the trust policy, change one item and nothing else: the value that **Your own tooling** displays in the **Connect storage** dialog, which is your external ID.